**Q: Okay, so I have my app credentials, but the Zoom RTMS signature also wants a stream ID and some meeting ID. Where am I supposed to get those?**

Both arrive in the webhook payload. The stream ID is the field `rtms_stream_id`. The other ID is `meeting_uuid` if the stream comes from a meeting or webinar, and `session_id` if it comes from a Video SDK session. According to the RTMS connection architecture guide in the partner-built Zoom plugin for Claude, you combine them with your client ID into the message that is signed with HMAC-SHA256 for the signaling and media WebSocket handshakes. For a meeting or webinar, the message looks like this, with `streamId` holding the value of `rtms_stream_id`:

```javascript
const message = `${clientId},${meetingUuid},${streamId}`;
```